An `authentication_error` in the building-blocks code-along, part of Anthropic's cwc-workshops repository of Code with Claude workshop materials, means the API key isn't exported in the current shell. The code-along consists of six short Python programs written against the plain Messages API, and its one-time setup puts the workshop key in the environment variable `ANTHROPIC_API_KEY`. Exporting the key in the shell that runs the program addresses the error:

```bash
export ANTHROPIC_API_KEY=<your workshop key>
```